**Q: Our engineers all use different coding tools. How did Delivery Hero give everyone the same AI models without forcing one tool on them?**

Delivery Hero centralized model access on Google Cloud, which hosts Claude and other AI models as a managed service. In front of that platform it placed LiteLLM, a proxy, meaning an intermediary that routes requests from engineers' tools to the models. Engineers kept whichever coding tools they preferred and could reach all Google Cloud models through them. Rodrigue Schäfer, Vice President of Platform at Delivery Hero, pointed to speed as a benefit in the Claude case study on the company: "This combination lets us move forward with the newest models. Otherwise, we might need to wait several months."